Stopping users' hooks while keeping the organization's managed hooks in Claude Desktop on 3P calls for `allowManagedHooksOnly` in each device's Claude Code managed settings:

```json
{
  "parentSettingsBehavior": "merge",
  "allowManagedHooksOnly": true
}
```

Keep `parentSettingsBehavior` if the device had no managed settings before. Plugins delivered by Claude Desktop lose their hooks under this setting too, except a plugin that those managed settings install and enable. The wrong key for this goal is `disableAllHooks`: placed in managed settings, it shuts off the administrator's managed hooks along with plugin hooks.